**I thought a Claude Code session could only reply to my Remote Control session on another computer after that one messaged first. Can it open the conversation?**

It can as of Claude Code 2.1.225, released August 8, 2026. That version let `SendMessage`, which passes messages between Claude Code sessions, start a conversation by name with your Remote Control sessions on other machines. `ListAgents`, which discovers sessions, shows them as `name [ref]`.

A safeguard for duplicate names came in the same release. A Remote Control recipient you had already confirmed was never swapped for a same-named session on the local machine when its own list couldn't be checked. Cross-session messaging itself arrived in 2.1.224 for macOS and Linux.